**Computer access capability (Claude Enterprise custom roles)**

Computer access is a capability in Claude Enterprise custom roles that lets members access their computer's files, apps, and browser from scheduled tasks, Claude on the web, or Claude Mobile. It also applies to chats in the new unified Claude experience (which combines chat and Cowork) that connect to a user's computer. Two things fall outside it. Sessions run from Claude Desktop on that same computer aren't affected, and Claude Code remote control is a separate capability that isn't affected either.